The product manager of a hotel pricing assistant objects to a mockup. A line reading "weekend occupancy is low, checking nearby rates next" looks to her like the model's private deliberation, and she doesn't want front-desk staff reading that.

What the mockup shows is a progress update, which is a different thing from reasoning. On supported models such as `claude-sonnet-5-5`, progress updates are short notes that Claude writes between tool calls for the person who is watching the agent. Each one reports what Claude found and what it does next.

They travel in thinking blocks, but the Messages API can reveal them without the reasoning. Setting `thinking.display` to `"updates"` fills in the notes and leaves the reasoning blocks empty. That display value is in beta, so every request also carries the `thinking-display-updates-2026-08-18` beta. Staff see the status note and none of the reasoning.